A contributor has opened a pull request against an early-stage add-on for the Model Context Protocol (MCP) and cannot tell who decides whether it merges, or who could shut the whole repository down. SEP-2133, the Final MCP extensions proposal created 2025-01-21, splits that authority for experimental extensions, which are optional additions to the protocol still in incubation. Every experimental extension MUST be tied to a Working Group or Interest Group, and the maintainers of that group run the repository day to day, so they are the people he should work with. Above them, the core maintainers keep oversight and are able to archive or remove an experimental extension repository. These are the rules as accepted in SEP-2133, and later protocol changes appear in the current specification.